Satispay's core transaction service is the system that runs every payment on the Italian company's network. Using Claude, Satispay's engineers upgraded this service from Java 8 to Java 21 and carried it through a major Spring upgrade in under four days. The original estimate for the work had been four weeks, and Anthropic's Satispay case study describes the result as 10x faster modernization.